**Q: I finally got my brand audit prompt tuned just how I like it, and honestly I don't want to retype it every week as new assets land. Can Claude Cowork repeat it on its own?**

It can, in two steps. Once the rules and grouping are right, save them as a skill, which keeps the rules written down so the check takes one line. Then set that skill as a scheduled task in Claude Cowork. Claude can, for instance, run the same audit every Friday at 2pm on whatever is new in the folder and post the summary to a Slack channel. One prompt covers both steps:

```
Save this as a skill called brand-compliance-audit, then schedule it to run every Friday at 2pm and post the summary to #brand-ops.
```